**OIDC client certificate outside its validity period**

The OIDC client certificate is the one the Claude apps gateway uses, under `token_endpoint_auth_method: private_key_jwt`, to authenticate to an identity provider (Claude Code v2.1.284 or later on the gateway server). If this certificate has expired or isn't valid yet, the gateway still starts. It logs a warning that sign-ins and refreshes will fail until you replace the certificate.